Shortened session length, the maximum session setting for Claude Enterprise organizations and Console accounts, is turned off by selecting "Disable" next to it. Disabling does not lift the limit from existing active sessions, which continue to expire at their scheduled time. New sessions return to the default behavior, where a session remains active as long as the user stays active.